**I'm coordinating with our cloud team on a customer-managed key for Claude Platform. What do I ask them to hand over before I touch the Admin API?**

Ask for two things. First, the key itself must already be created in one of three services: AWS KMS, Google Cloud KMS, or Azure Key Vault. Second, they need to keep the values that the provider's setup steps tell them to copy.

You use details of that existing key when you register it as a customer-managed encryption key (CMEK) external key. The create call takes the key ARN for AWS and the full key resource name for Google Cloud. For Azure, it takes the vault URI, the key name, and the vault's tenant ID.